**Q: I'm connecting a gateway to Claude Tag and the dialog says "The check can't run right now. Try again later, or skip the check and record why." I assumed our gateway was rejecting something and have been reading its logs for an hour. What did we misconfigure?**

This message doesn't point to your gateway. When you connect a gateway on Claude Tag's **Federated agent access** page, the connection check uses test tokens that Anthropic produces. The message means Anthropic couldn't produce those tokens, so the problem is on Anthropic's side. Wait a few minutes and click **Run check and connect** again. If the message persists, the dialog's **Skip the check** option lets you connect without the check after you enter a reason.